Developers who want to see how MCP in VS Code supports AI coding with Claude can watch an on-demand technical deep dive hosted on claude.com. According to its description, VS Code's full implementation of MCP unlocks powerful AI coding workflows with Claude, and the session is built around showing how. One speaker from Anthropic and two from Microsoft are featured. The webinar's title is "Building the future of AI coding with MCP in VS Code and Claude."